Kwame, an inventory analyst who codes on the side, wants Claude to search his parts list by keyword, cap the number of results, and get a hint about which lookup to try first. He needs to know which argument goes where.

The Cloudflare Workers example in the `build-mcp-server` skill of Anthropic's mcp-server-dev plugin shows it. `new McpServer()` takes an object with `name` and `version`, then an object with an `instructions` string, which is where the hint belongs. `registerTool()` takes a tool name, a config object (`description`, a zod `inputSchema`, `annotations`), and an async handler that returns a `content` array of text.

```typescript
server = new McpServer(
  { name: "my-service", version: "0.1.0" },
  { instructions: "Prefer search_items before get_item — IDs aren't guessable." },
);

async init() {
  this.server.registerTool(
    "search_items",
    {
      description: "Search items by keyword. Returns up to `limit` matches.",
      inputSchema: {
        query: z.string().describe("Search keywords"),
        limit: z.number().int().min(1).max(50).default(10),
      },
      annotations: { readOnlyHint: true },
    },
    async ({ query, limit }) => {
      const results = await upstreamApi.search(query, limit);
      return { content: [{ type: "text", text: JSON.stringify(results, null, 2) }] };
    },
  );
}
```